Specific, measurable, clinically meaningful and regulatory-acceptable are the four qualities demanded of a trial's main measurement by the clinical-trial-protocol skill in Anthropic's anthropics/healthcare repository; its sample wording is "Mean change from baseline in [measure] at Week 24". Support for the choice comes from similar trials, from FDA guidance found during Step 1 research, and from clinical meaningfulness. The measurement is paired with a goal phrased as a clear hypothesis, for instance "To evaluate the efficacy of [intervention] compared to [control] in [population]". The pair forms the Primary Objective and Endpoint row.